A freshly installed copy of IP Legal, the intellectual property plugin in the Claude marketplace, may have no practice profile yet, or a profile that still holds placeholders. To fill it in, the plugin conducts an interview that learns how the user's IP practice works and writes the profile. The same interview serves for re-onboarding. This is the job of the `cold-start-interview` skill.